An organization owner at a coffee roaster agrees to create a Claude Enterprise credential before lunch and pass it to the developer "sometime this afternoon, when I open that page again."

That plan fails, because the full secret of a new Compliance Access Key, the credential for Claude's Compliance API, is displayed only once. The value begins with `sk-ant-api01-` and has to be copied into a secrets manager right away, while it is still showing. It should never go into source control.

To run the Compliance API shell samples afterward, the developer sets the key as the environment variable that those samples read:

```bash
export ANTHROPIC_COMPLIANCE_ACCESS_KEY=sk-ant-api01-...
```

The cURL examples pick the key up from `$ANTHROPIC_COMPLIANCE_ACCESS_KEY`.